A music school's scheduling assistant on the Claude API received a teacher's calendar password in turn four of a long chat. The developer erased it from that message, switched on `prefix_mismatch_behavior: "drop_block"` under `thinking.block_binding` so that the edited conversation would keep succeeding, and closed the ticket.

The cleanup is unfinished. `"drop_block"` lets requests go through, but the `thinking` and `redacted_thinking` blocks, which carry Claude's earlier reasoning, remain in the history that the app stores. Any of them may repeat the password, and nobody can read or edit their contents to find out.

The developer has to delete every such block that comes after turn four, where the password first appeared. Had the text been in `system` or `tools`, all the blocks would go. The same rule covers injected text and personal data that must be deleted.